A team that self-hosts agent sandboxes may want each session to start clean, with a filesystem, resource limits and network controls that belong to that session alone. In Claude Managed Agents, the deployment pattern that provides this is called sandbox-per-session: a new sandbox is used for each session. The feature is available in beta, identified by the header value `managed-agents-2026-04-01`, on two platforms: Claude Platform on AWS and the Claude API.